The model name next to the send button is the control for switching models in a Claude chat. It works in two steps:

1. Click the model name.
2. Choose a model, or click "More models" to see additional options.

The chosen model is used starting with Claude's next response.